An engineer whose agent scores poorly on her team's accuracy tests is unsure whether changing the framework underneath it could help, or whether only more prompt work will.

OffDeal, an AI-native investment bank, measured this step separately. In Anthropic's OffDeal case study, CEO and founder Ori Eldarov said that just switching to the Claude Agent SDK moved OffDeal's score on its internal eval from 25% to 60%. He called it "a massive climb just from switching a few lines of code."

The eval is an internal benchmark that scores the accuracy of Archie, OffDeal's agent, on complex, multi-part M&A queries over real production data. Eldarov noted that 60% is a composite score across qualitative and quantitative rubrics, not a simple pass/fail rate. Later improvements to MCP design and prompting pushed the score to 85%.